**Asking a person when auto mode's safety check is unavailable**

Tool calls get denied when auto mode's safety check isn't available in a Python Agent SDK session. An app with a human answering its `can_use_tool` callback can receive those calls there instead by passing `ask_when_auto_mode_cannot_check=True` in `ClaudeAgentOptions` (the default is `False`). Nothing checks a call that the callback allows, which makes the option unsuitable when no person answers. Two limits remain: certain denials, such as a timed-out check, still come from Claude Code, and any custom auto mode block rule loaded in the session causes every such call to be denied. The version requirement is Python Agent SDK 0.2.194 and Claude Code v2.1.339 or later.